Opus and Sonnet support for Claude structured outputs, the feature that makes output follow a JSON schema, covers seven Opus models and four Sonnet models.

- Opus: `claude-opus-4-5-20251101`, `claude-opus-4-6`, `claude-opus-4-7`, `claude-opus-4-8`, `claude-opus-5`, `claude-opus-5-5`, `claude-opus-5-6`
- Sonnet: `claude-sonnet-4-6`, `claude-sonnet-5`, `claude-sonnet-5-5`, `claude-sonnet-5-6`